Each official Model Context Protocol (MCP) SDK follows the idioms and best practices of the language it is written for. The Rust SDK follows Rust conventions, the Ruby SDK follows Ruby conventions, and the same holds for all ten. What the SDKs have in common is a set of capabilities, including building MCP servers and MCP clients. Installation instructions and examples are on the SDK page for the chosen language.